Having drafted his first autonomous helper for a Claude Code plugin, Oluwaseun, a computer science student, wants finished models to compare it with and a way to check his file. The agent-development skill in Anthropic's plugin-dev toolkit supplies both. It has two examples: agent-creation-prompt, which shows the AI-assisted workflow, and complete-agent-examples, which contains 4 full agents. Three reference docs go deeper: agent-creation-system-prompt, which comes from Claude Code, system-prompt-design at about 4,000 words, and triggering-examples at about 2,500 words. The skill's single utility script is `validate-agent.sh`. Oluwaseun can read the four full agents beside his draft, consult the references for the prompt and triggering, and then turn to the script for validation.